Claude answers questions in `#safety-alerts`, a Slack channel that every depot of a rail operator shares. Yet a lookup with the northern depot's workspace ID and the channel's ID comes back as an empty list.

The record may be filed under the whole company. When a channel is shared with an entire Slack Enterprise Grid, the grouping of several workspaces under one company, Claude Tag can store it under the Grid's own Slack ID instead of a workspace's ID. That ID is the Slack org ID, and it starts with `E`.

To fetch these channels from the Claude Tag API (beta, limited to Claude Enterprise organizations), call List Slack Channels and pass the Grid's ID as `slack_workspace_id`. In the returned channel, `slack.workspace_id` holds the Grid's ID as well. The filter is named `slackWorkspaceId` in Java, `slackWorkspaceID` in PHP, and `SlackWorkspaceID` in C# and Go.